`/v1/organizations/analytics/usage` and `/v1/organizations/analytics/cost` are the endpoints of the Usage and Cost Analytics API on Claude Platform, which is in beta. An organization calls them to track its usage and its costs. A second API with a similar name, the Usage and Cost API, is the legacy API for this data. Its usage endpoint is `/v1/organizations/usage_report/messages`.